`human_review` is a member of `inference_data_privacy` in the Anthropic Terraform resource `anthropic_beta_workspace`. It sets whether Anthropic's human review applies to the Workspace, through a `type` of "disabled" or "enabled". The value `disabled` needs Anthropic's approval. If the argument is left out, a new workspace gets `enabled` and an existing workspace keeps the value it has.

```terraform
inference_data_privacy = {
  human_review = { type = "enabled" }
}
```